**Memo to a new teammate: why our Claude research agent is built the way it is**

Here is the reasoning behind three parts of our literature-review agent, so that you can extend it without undoing them.

**One model runs the main loop.** You will notice that extracting citations from papers is simple enough for a cheaper model. Please don't switch the main conversation over for that step, because a mid-session model change invalidates the prompt cache. We delegate extraction to a subagent, a second agent that handles only that sub-task on the cheaper model. Since we build on Managed Agents, the subagent is defined as an entry in the `multiagent` roster. The main loop keeps its model and its cache.

**New capabilities load on demand.** Ask whether you are adding a tool or an instruction. We connect to many databases and any one request touches only a few, which is the case tool search is designed for. Guidance that matters only for certain tasks, such as our format for survey summaries, goes into Skills, which Claude loads when they are relevant. Either route keeps the fixed context small.

**Three context patterns run side by side.** It may look redundant to use context editing, compaction and memory together, but each covers a separate need, and many long-running agents on the Claude API combine them. Context editing prunes stale turns by clearing old tool results and thinking blocks. Compaction summarizes earlier context when the conversation nears the context window limit. Memory, a directory of files that Claude reads and writes, holds the reading list from one session to the next.